**Counting exercise: deriving platform lists for keep-tail compaction by subtraction**

Keep-tail compaction (beta, Messages API) replaces the older part of a Claude conversation with a summary while the recent turns stay word for word. Its per-platform model lists are easier to learn as deductions from the largest one.

**Start at 18: the Claude API.** Claude Fable 5.2, 5.1, 5 (three); Mythos 5.2, 5.1, 5 and Mythos Preview (four); Opus 5.6, 5.5, 5, 4.8, 4.7, 4.6 (six); Sonnet 5.6, 5.5, 5, 4.6 (four); Haiku 5.5 (one).

**Take away one: 17.** Dropping Claude Mythos Preview yields the list used by both Claude Models on Google Cloud (Google managed) and Microsoft Foundry (hosted on Anthropic). These two platforms support the same models.

**Take away one more: 16.** Removing Mythos 5 as well gives Amazon Bedrock (bedrock-runtime), where the feature is available through the InvokeModel API.

**From 16 to 11: plain Amazon Bedrock.** Subtract six models from the bedrock-runtime list, namely Opus 5.6, Opus 4.6, Sonnet 5.6, Sonnet 4.6, Fable 5.2 and Mythos 5.2. Then add Mythos 5 back, since of the two Bedrock listings only the plain one includes it. Neither Bedrock list is a subset of the other.

**End at 7: Microsoft Foundry (hosted on Azure).** From the original 18, strike every Fable and Mythos model (seven), then Opus 5.6, Opus 4.7, Opus 4.6 and Sonnet 4.6 (four). What survives is the smallest list: Opus 5.5, Opus 5, Opus 4.8, Sonnet 5.6, Sonnet 5.5, Sonnet 5 and Haiku 5.5.